**Q: My users' messages are different every time, so there's nothing to cache, is there? I'm using Claude with a bunch of tools and a long set of instructions.**

You have the typical case for caching. Prompt cache breakpoints, the `"cache_control": {"type": "ephemeral"}` markers that tell Claude to cache work up to a given point, aren't restricted to text blocks in messages. You can also add them to system prompts and to tool definitions.

Those two spots are in fact the most common caching opportunities, because they rarely change between requests. A cache is only used when the content up to and including the breakpoint is identical, and your tools and system prompt meet that condition on every call, however much the user messages vary.